A request that lists files through the Claude API's beta Files API without stating a page size uses a page size of 20 items. Any size from 1 to 1000 can be requested instead, so a caller with many files can take up to 1000 metadata records per call. The page size on `GET /v1/files` (List Files) is controlled by the optional numeric query parameter `limit`, which is mutually exclusive with `ids[]`.